On the first of each month, a property manager's system drafts a newsletter for every building. A timer releases the whole list to a pool of workers at once, and the opening seconds fill with 429 errors from the Claude API.

Sending everything together can trip a ramp limit, which caps how fast an organization's token usage on a model can grow. Even a burst within a few seconds can count as a sharp increase. Scheduled or bulk jobs should start at a low rate and spread requests evenly.

A second route is the Message Batches API, which isn't subject to ramp limits. It has its own rate limits instead: requests per minute, the number of batch requests in the processing queue, and 100,000 batch requests per batch.